Sailors ask a Python chatbot for tide times, and its developer wants to collect each tool call's arguments by hand as they stream. A tangle of nested `if` statements has become hard to follow.

The Anthropic Python SDK's event loop pairs well with `match event.type` and guarded cases. A `dict[int, str]` keyed by `event.index` holds one string per tool block. This example uses `claude-opus-5-6` with fine-grained tool streaming, which skips server validation, so `json.loads` is guarded.

```python
import json
import anthropic

client = anthropic.Anthropic()
tool_inputs: dict[int, str] = {}

with client.messages.stream(
    model="claude-opus-5-6",
    max_tokens=1024,
    tools=[{
        "name": "get_tides",
        "description": "Get tide times for a harbor",
        "eager_input_streaming": True,
        "input_schema": {
            "type": "object",
            "properties": {"harbor": {"type": "string"}},
            "required": ["harbor"],
        },
    }],
    messages=[{"role": "user", "content": "Tides in Falmouth?"}],
) as stream:
    for event in stream:
        match event.type:
            case "content_block_start" if event.content_block.type == "tool_use":
                tool_inputs[event.index] = ""
            case "content_block_delta" if event.delta.type == "input_json_delta":
                tool_inputs[event.index] += event.delta.partial_json
            case "content_block_stop" if event.index in tool_inputs:
                raw_input = tool_inputs[event.index]
                try:
                    parsed = json.loads(raw_input)
                except json.JSONDecodeError:
                    print(f"Invalid tool input: {raw_input}")
                else:
                    print(f"Tool input: {parsed}")
```

The guard on the last case limits parsing to blocks that were registered as tool calls.